A support engineer's logging script crashed on the day everything finally worked. It tests the team's encryption key with Anthropic and prints the returned error text in uppercase, which went fine while the key was misconfigured and broke as soon as the key passed.

The cause lies in how the Claude API's Validate External Key endpoint, part of the beta organization API, fills its `error` field. The field is a string or null. It holds the error message when `status` is `failure`, meaning the encrypt/decrypt roundtrip against the customer's KMS (key management service) key failed or timed out. Otherwise it is null. Her script tried a string operation on that null. The fix is to check `status` first and read `error` only when the value is `failure`, or to handle null explicitly before printing.